`mcp_servers` and `mcp_toolset` are the two pieces that every Messages API request needs in order to use Claude's beta MCP connector, which reaches remote Model Context Protocol servers. The first defines the server, and the second goes in `tools` and matches it by name. Both are passed on each request:

```json
"mcp_servers": [
  {"type": "url", "url": "https://mcp.example.com/sse", "name": "example-mcp", "authorization_token": "YOUR_TOKEN"}
],
"tools": [
  {"type": "mcp_toolset", "mcp_server_name": "example-mcp"}
]
```